**Q: Checking my understanding: if Claude Code's telemetry is off, the Code Modernization plugin sends nothing to Anthropic either. Right?**

That's correct. The Code Modernization plugin sends its usage counts through Claude Code's own telemetry, so when that is off, nothing is sent to Anthropic. The plugin makes no network call itself and adds no identifier to the counts. For this purpose it writes one file, a small `telemetry-state.json` of hashes kept in the plugin's own data folder. That file exists so that the same counts are not sent twice.